Suppose each customer of a remote MCP server has their own URL, and their authorization servers don't offer Dynamic Client Registration (DCR). Claude still needs a client identity at each one. A customer whose metadata lacks either `"client_id_metadata_document_supported": true` or `"none"` in `token_endpoint_auth_methods_supported` normally sends Claude back to DCR, which depends on a `registration_endpoint`. Getting both values advertised on every customer's authorization server enables the approach recommended for this situation, the Client ID Metadata Document (CIMD).